The `read:analytics` scope is what a key needs for a Claude Enterprise organization to call the Usage and Cost Analytics API (beta), which reports token usage and cost. The organization's primary owner first turns on the Analytics API in claude.ai and then creates the key there. A `read:analytics` key created at the parent organization level is the one to use for reporting across that parent's child organizations.